Running an engagement census takes two steps and uses transcripts that a Claude app has already produced. First, for each scaffold instruction in the prompt, count the artifacts that the instruction demands. Second, subtract the number of times the marker occurs in the prompt itself, because static text would otherwise masquerade as engagement. The corrected counts show which instructions the model acts on. The census comes before any edit to those instructions.